Setup errors during replacement of a setup-created certificate authority (CA) on a Claude Enterprise MCP tunnel must be corrected, and setup rerun, before you continue. Left alone, they stay hidden: the proxy serves its current certificate until expiry, and the daily renewal is silent until 30 days before that date. Next, check that the stored CA signed the stored server certificate. The Docker Compose form is:

```bash
sudo openssl verify -no-CApath -no-CAstore -CAfile data/ca.crt data/tls.crt
```

Go on only if it prints `OK`; with any other result, revoke nothing.